`items.model.effort` in the `anthropic_beta_agents` data source of the Anthropic Terraform provider (public beta) describes how hard Claude works on each inference call. It is one of `low`, `medium`, `high`, `xhigh` or `max`, and the schema exposes each level as a nested attribute. The attribute is always present: when no effort is supplied, it is resolved to the per-model default at save time.

```hcl
data "anthropic_beta_agents" "all" {}

output "first_effort" {
  value = data.anthropic_beta_agents.all.items[0].model.effort
}
```